A genealogy site's old-letter transcriber was given 90-minute identity tokens, and now the Claude API rejects its sign-in with `jwt_lifetime_too_long`. The tokens are JWT-SVIDs from Idira Secure Workload Access, which Workload Identity Federation exchanges for Anthropic access tokens.

A JWT-SVID's lifetime is its `exp` claim minus its `iat` claim. That number should be `3600` seconds or less unless the federation issuer's maximum has been raised, and 90 minutes is 5400 seconds.

The developer can fix it from either end:

- In Idira, lower the trust domain's `jwt.token_ttl` to `3600` or below.
- In the Claude Console, raise the federation issuer's maximum lifetime.

The rule's `token_lifetime_seconds` is a different setting: it limits how long the Anthropic access token lasts.